A data protection officer (DPO) at a fintech reads a clean-looking weekly report before a release. What she needs to know is whether it actually examined the company's financial privacy notice, or only the website policy because the other file could not be found.

The policy-monitor skill in the privacy-legal plugin of Anthropic's claude-for-legal repository addresses this directly. It tells Claude that if a sweep cannot locate a sectoral notice, meaning the separate notice that a regime such as GLBA requires, it must say so explicitly and must not silently default to comparing practice only against the website policy. The skill gives its reason with her very situation: a fintech DPO relying on a sweep that ignored GLBA "would ship with an outdated regulator-facing notice and no warning." Its instruction is to "Surface the gap loudly."